Devon wants only company accounts to work on company laptops. He set `forceLoginMethod` and `forceLoginOrgUUID` in Claude Code's managed settings and assumed local Cowork tasks were covered.

Cowork tasks skip both checks, because Claude Desktop signs the task in. For Cowork, he sets `forceLoginOrgUUID` in the Claude Desktop policy, which his device management tool installs. The value is the organization ID, which an Owner can copy from claude.ai admin settings.

On macOS, in the `com.anthropic.claudefordesktop` profile:

```xml
<key>forceLoginOrgUUID</key>
<string>xxxxxxxx-xxxx-xxxx-xxxx-xxxxxxxxxxxx</string>
```

On Windows, under `HKLM\SOFTWARE\Policies\Claude`:

```reg
"forceLoginOrgUUID"="xxxxxxxx-xxxx-xxxx-xxxx-xxxxxxxxxxxx"
```

After Claude Desktop restarts, outside accounts see "This account is not approved by your enterprise admin". If Claude Desktop can't read the value as an organization ID, nobody can use the app on that computer.